Dana supervises students at a law school clinic that serves tenants. While filling in a description of her organization for a legal assistant, she has to say what kind of practice it is, and the clinic is neither a law firm nor a company's legal department.

The Company Profile template, shared by all Claude for Legal plugins and kept in Anthropic's claude-for-legal repository, has a category for her. Its first field offers four practice settings:

```
**Practice setting:** [Solo/small firm | Midsize/large firm | In-house | Government/legal aid/clinic]
```

Dana's clinic falls under Government/legal aid/clinic, a single option that also takes in government and legal aid offices. Law firms split by size between Solo/small firm and Midsize/large firm, and In-house is the remaining choice.